`codeSessionRetentionDays` has Claude Desktop on third-party (3P) delete idle Code sessions automatically. The app removes the session, its conversation, and its Git worktree, though the worktree is spared in some cases, such as uncommitted changes or a pinned session. Other files in a working folder that the user chose stay. Version 20.3155.0 or later adds two behaviors: it deletes addresses visited in the built-in browser that are older than the period, and it keeps an idle session while a session forked or started from it is in use or hasn't been idle for the period itself.